**Q: Our helper function stamps the same optional properties onto every Claude API tool before sending. We're about to add the wait tool. Anything to watch for?**

Yes, exempt it from that helper. The wait tool (`wait_20261101`, a client tool that is part of async tools) accepts just one of the optional tool definition properties: `cache_control`, which sets a prompt-cache breakpoint.

The API returns a 400 error if the wait tool carries any of the other five:

- `strict`
- `defer_loading`
- `allowed_callers`
- `input_examples`
- `eager_input_streaming`

Several of these, like `defer_loading`, are broadly available on other tools, so a generic helper can break on this entry. Have it check for the `wait_20261101` type and pass through nothing except `cache_control`.